An internal tool that drafts release notes for a firmware team sometimes fires bursts of requests when many branches merge at once. Its developer capped the project's spending in the Claude Console last week, ticked "limits" off his list, and assumed request bursts were covered by the same form.

A Claude Platform workspace has two kinds of limits, spend limits and rate limits, and the Claude Console doesn't configure them in one place. Each kind is set on a different Console page. Setting the release-notes workspace's spend limit was therefore one of two jobs.

To deal with the bursts, he goes to the Console page for rate limits and sets the workspace's rate limits there as a separate step. His setup checklist for new workspaces now carries two lines, one for the spend limit page and one for the rate limit page.